# How to turn a PDF into prompt text for Claude (Python)

The Claude Cookbook guide "Summarization with Claude", published August 7, 2024, summarizes a sublease agreement that arrives as a PDF. Before any call to the Claude API, it converts the file to a plain string in three steps and wraps them in one function, `get_llm_text(path)`.

```python
import re
import pypdf

def extract_text_from_pdf(pdf_path):
    with open(pdf_path, "rb") as file:
        reader = pypdf.PdfReader(file)
        text = ""
        for page in reader.pages:
            text += page.extract_text() + "\n"
    return text

def clean_text(text):
    text = re.sub(r"\s+", " ", text)
    text = re.sub(r"\n\s*\d+\s*\n", "\n", text)
    return text.strip()

def prepare_for_llm(text, max_tokens=180000):
    return text[: max_tokens * 4]

def get_llm_text(path):
    extracted_text = extract_text_from_pdf(path)
    cleaned_text = clean_text(extracted_text)
    llm_ready_text = prepare_for_llm(cleaned_text)
    return llm_ready_text
```

1. **Extract.** `extract_text_from_pdf` opens the file with `pypdf` and joins the text of every page.
2. **Clean.** `clean_text` replaces each run of whitespace with a single space. Its second substitution is aimed at page numbers, and `strip()` removes whitespace from both ends.
3. **Truncate.** `prepare_for_llm` keeps the first `max_tokens * 4` characters, which is 720,000 characters at the default of 180000.

Treat the truncation limit as an estimate. The function never counts tokens; it assumes that a token averages 4 characters. Whatever lies past the cutoff is discarded, so the end of a very long contract would never reach Claude.

Call `text = get_llm_text(pdf_path)` and insert the returned string into the summarization prompt. Printing `text[:500]` shows the opening of the prepared document. If you already have the document as pasted text, you can skip the PDF handling and assign it to `text` directly.